Claude Cowork can navigate the user's logged-in browser, provided that Claude in Chrome is connected. With that connection in place, Cowork opens pages as the user, so it can reach content that sits behind a sign-in. Examples include vendor portals, internal dashboards and forms behind a login. Claude Chat, the conversational way of working with Claude, cannot do this.